Before his colleagues connect their diagramming account to Claude, a systems administrator at an architecture firm wants the exact names of the operations that an assistant could perform on the diagrams themselves.

The MindMeister plugin's listing in the Claude marketplace publishes the tools of the MindMeister MCP server, which connects a MindMeister workspace to an authorized AI assistant. Eight of them share the `mm_maps_` prefix and concern mind maps:

```
mm_maps_create
mm_maps_create_from_template
mm_maps_delete
mm_maps_duplicate
mm_maps_export
mm_maps_get
mm_maps_list
mm_maps_move
```

Two tools create maps, `mm_maps_create` and `mm_maps_create_from_template`, and the others delete, duplicate, export, get, list and move them. The administrator should note that deletion is among the available operations. The server also has a separately named tool, `mm_changes_apply`, which sits outside the `mm_maps_` group.